`mcp_oauth` is the vault credential that holds the tokens for a Model Context Protocol (MCP) server that uses OAuth in self-hosted Claude Managed Agents. Your server refuses this credential unless it has an encryption key or a secret manager. The Kubernetes and Docker Compose installs set the encryption key.